**Q: How do I make a Claude Code skill run separately from my main chat?**

Add `context: fork` to the skill's frontmatter. Claude Code then starts a new subagent of the type named in the `agent` field and hands it the skill content as its prompt.

```yaml
---
name: deep-research
description: Research a topic thoroughly
context: fork
agent: Explore
---

Research $ARGUMENTS thoroughly:

1. Find relevant files using Glob and Grep
2. Read and analyze the code
3. Summarize findings with specific file references
```

The subagent runs in isolation and doesn't see your conversation history, so the skill's instructions must stand on their own. `agent` accepts the built-in `Explore`, `Plan` or `general-purpose` agents, or a custom subagent from `.claude/agents/`. If you omit it, Claude Code uses `general-purpose`.